**Reporting on more than a month of Claude usage**

A quarterly report takes several calls, because 31 days is the longest range one request to the Usage and Cost Analytics API (beta) can cover. A request that gives only a start runs for 31 days or up to now, whichever comes first, and that point is the default `ending_at`. Requests grouped by claude.ai project or project tag follow their own rules for `ending_at`, time bucket, and range.